**Q: If some people on my uploaded list are already in our Common Room workspace, they hold on to their existing owner and scores when Claude qualifies the list, right?**

Yes. In List Mode, the Common Room prospect skill's procedure for qualifying a seller-supplied list, Claude splits known records from new ones by checking every row with the commonroom_list_objects tool. Contacts are looked up by email and organizations by domain. Any record that turns out to be in Common Room already keeps its scores, owner, segments and signals. The step that follows, a lookup in Common Room's Prospector, is for the new rows.